**How to install and run the Browser Toolset Quickstart**

These steps set up the Browser Toolset Quickstart, the example of Claude's browser toolset in the anthropics/claude-quickstarts repository.

1. Prepare a safe place to run it. The project's README warns that the pages the model visits affect what it does next. Use a throwaway browser profile inside a sandbox with egress controls, not your everyday browser. Before aiming it at anything else, read "Running a browser toolset safely" in `browser-toolset.md` in the Python or TypeScript Anthropic SDK repository.

2. Check the prerequisites. You need an Anthropic API key in `ANTHROPIC_API_KEY` and Python 3.10+ or Node.js 20+. The SDK must include the browser toolset helpers: `anthropic` 2.0 or later (`anthropic.tools.browser`) or `@anthropic-ai/sdk` 1.0 or later (`@anthropic-ai/sdk/helpers/beta/toolsets`).

3. Provide Chromium. The binary is taken from `CHROME_PATH`, or from `google-chrome` or `chromium` on your `PATH`. On Ubuntu, the snap-packaged Chromium cannot open a profile under `/tmp`, so install Google Chrome's `.deb` or set `CHROME_PATH` to a non-snap build.

4. Install the dependencies for your language.

```bash
cd browser-toolset/python
python -m venv .venv && source .venv/bin/activate
pip install -r requirements.txt
```

```bash
cd browser-toolset/typescript
npm install
```

5. Give it a task.

```bash
python run.py "Open example.com and tell me the heading"          # Python
npm run start -- "Open example.com and tell me the heading"       # TypeScript
```

Messages are printed as they arrive: first the model's tool calls, then its final answer. The entire command line is treated as the task. Because `run.ts` parses no options, even `--help` is sent to the model, whereas `run.py` handles `--help` itself.